A colleague invited to a Claude artifact from another organization under the same parent organization (beta on Enterprise plans) is treated as someone invited from outside your organization. They count toward the limit of 50 people per artifact. Whatever access level they hold, they can duplicate most artifacts into their own organization. Removing their access later doesn't remove the copy they made.